The Page 1 bullets in the initiating-coverage skill's report template, part of Anthropic's anthropics/financial-services repository, form the main text of an initiation report's Investment Update page. There are 3-4 of them, the fourth being optional, and each is marked with the ■ character. A bullet opens with a bold topic header that captures its main point. After the header come 3-5 sentences of explanation containing specific numbers, comparisons and analysis.